**ZDR and HIPAA: any exceptions in Managed Agents?**

Question: I keep mixing these up. For Claude Managed Agents, including memory stores in self-hosted sandboxes, which of zero data retention and HIPAA has a carve-out?

Answer: Only zero data retention (ZDR) has one, and it is narrow. Claude Managed Agents (beta) is not eligible for ZDR, with a single exception: self-hosted Managed Agents under Legacy ZDR. HIPAA has no carve-out. Managed Agents is not eligible for HIPAA, and that status applies to all of its sub-features, which includes memory stores in self-hosted sandboxes. Keep in mind as well that sessions are stateful resources, and their transcripts persist until you delete them.